"Revenue was higher than budget due to higher revenue" explains nothing because it is circular, and "Expenses were elevated this period" leaves open which expenses rose and why. Labels can fail too: "timing" needs to say what came early or late and when it normalizes, "one-time" needs the item identified, and "various small items" is not enough for a material variance, which calls for further decomposition. Commentary that covers only the biggest driver misses offsetting items. All six appear as narrative anti-patterns in the variance-analysis skill of Anthropic's finance plugin (knowledge-work-plugins repository).